What can a team keep when it rebuilds a multiagent prototype for real workloads on the Claude API? If the prototype follows the Python orchestration mode example, four design choices stay as written. System messages remind the model that the mode is active. The Workflow tool's description grants standing consent to fan out without asking. Work is journaled. A second wave of subagents verifies the first. The rebuild goes into what surrounds them, typically isolation for model-written scripts, a journal that lasts, and an enforced budget. That surrounding layer is called the execution substrate.